**Q: How did Magnific decide which model to put at the center of its agent?**

Through side-by-side testing with blind human scoring. Magnific, the AI creative platform, is multi-model by design, and it tested frontier and open models against each other for the central role in its agent. Human evaluators score a fixed set of creative tasks blind. The comparison covers Magnific's agent running on different models as well as other creative agents on the market. Magnific was looking for a model that could reason and call tools reliably across a long session while respecting the brand constraints that enterprise customers set for every asset. The Claude-powered version of the agent came out ahead in these evaluations.